# Design note: one profile for Claude Desktop versions on either side of 18.19841.0

**Context.** Our MDM profile sets two app-behavior keys, `organizationAnnouncement` and `deploymentLogo`, and leaves the connection to other sources. App-behavior keys are those a profile can set without managing the whole Claude Desktop configuration.

**Behavior before 18.19841.0.** Most app-behavior keys were a single group. Setting any member made the app ignore other sources' values for the entire group, so on those versions every app-behavior key we use belongs in the profile.

**Behavior from 18.19841.0.** The app takes from the profile alone each key the profile sets, plus that key's related keys. Our two keys have none. Neither do `installedUpdateEnforcementEnabled`, `updateViaUpdatesHost`, `disableWslSessions`, `claudeCodeProcessWrapperEnabled`, `builtinBrowserClientCertificateHosts`, `remoteFileDownloads`, `disableConfigDeprecationWarnings` and `sshHostProgramsPreinstalled`.

**Risk.** Values that earlier versions ignored can apply from the first launch after the update. With our current profile, a local `disableAutoUpdates` lets the user turn off updates, and a local `egressProxyUrl` naming a dead proxy cuts the app off from the inference provider until it is removed locally or the profile sets the proxy.

**Decisions.**

1. Before updating, audit what the local configuration, the bootstrap server and the Enterprise Admin Console set for app-behavior keys that the profile leaves out.
2. Set in the profile every key that no other source may change.
3. After adding a key, review its related keys. Any that the profile doesn't set take their defaults, and any that we add bring their own related keys.
4. Ship no blank placeholders. An empty or unreadable value still makes the app ignore other sources for that key and its related keys.